A contributor is writing a `match` over a generated enum in Anthropic's Rust client library. He wants to be alerted when the API gains a new member, and his first idea is to list every case so that compilation breaks.

The CLAUDE.md of anthropics/anthropic-sdk-rust rules that out. The alert he wants is called a tripwire, and a tripwire is a test that fails, never a build of the library that fails. Hand-written code treats a generated variant, field or enum value that it doesn't name like an unknown one, using `_` or `..` in its patterns.

The check on the list moves into tests. `src/helpers/tripwires/mod.rs` checks the lists. When a list is private to its module, a test named `tripwire_…` placed beside that list does the checking instead.